An inbound CIM (Confidential Information Memorandum) or teaser can get a quick pass/fail in Claude for Financial Services through `/screen-deal`, the deal-screening skill. Finding companies, checking the CRM and drafting outreach to founders is the job of `/source`, or deal-sourcing. Once diligence is under way, `/dd-checklist` (dd-checklist) lays out checklists by workstream and `/dd-prep` (dd-meeting-prep) readies the team for management presentations and expert calls. These skills come with Anthropic's private-equity vertical plugin.